"Privacy and legal", a collection in the Claude Help Center, addresses three questions about data in separate articles. Their titles are "Does Anthropic crawl data from the web, and how can site owners block the crawler?", "Can I use my Outputs to train an AI model?", and "What is Anthropic’s policy for handling governmental requests for user information?".